Local Claude Code runs on your machine, but it still sends data over the network in order to interact with the large language model (LLM). That data includes all user prompts and all model outputs, and it is encrypted in transit with TLS 1.2 or later. Claude Code is compatible with most popular VPNs and LLM proxies.